Once a quarter, a bicycle retailer runs a Python job that has Claude analyze its sales season at length and then emails the result. The job needs room for a huge answer but uses only the finished text.

The Anthropic Python SDK requires streaming for large `max_tokens` values to avoid HTTP timeouts, and `get_final_message()` hides the events:

```python
client = anthropic.Anthropic()

with client.messages.stream(
    max_tokens=128000,
    messages=[{"role": "user", "content": "Write a detailed analysis..."}],
    model="claude-opus-5-6",
) as stream:
    message = stream.get_final_message()

for block in message.content:
    if block.type == "text":
        print(block.text)
```

The `get_final_message()` call goes inside the `with` block and returns the complete `Message` from `claude-opus-5-6`. The loop afterward checks `block.type == "text"` and prints only the text blocks, which is where the job would build its email body.